With a git remote on gitlab.com, Claude Code links the issue reference `owner/repo#123` to the following URL:

```
https://gitlab.com/owner/repo/-/issues/123
```

The path has a `/-/` segment between the repository name and `issues`. Clicking works in an interactive session whose terminal supports hyperlinks. Only the two-part form qualifies, so a nested GitLab path like `group/subgroup/project#123` stays plain text.